Two regional teams share one translation-review agent on Claude Managed Agents. Most runs should use one location for model processing, but a team wants to try a batch elsewhere, and the developer is about to clone the whole agent for that one difference.

No clone is needed. On August 7, 2026, Claude Managed Agents gained control over where model inference runs, through the `inference_geo` setting. The developer sets `inference_geo` inside the `model` object when creating the agent, which pins the inference geo for that agent. The value can also be overridden for a single session, and that override suits the trial batch.

Before choosing a value, the developer should check Claude Platform's data residency information, which lists the available geos and their pricing.